**Type mismatch after listing memories in the Rust SDK**

*My helper function accepts a `BetaManagedAgentsMemory`. It works with what `retrieve` gives me, but not with the items I get from listing a memory store. Aren't they the same thing?*

They are two different types. In the Anthropic Rust SDK, the beta method `client.beta().memory_stores().memories().list(MemoryListParams)` calls `GET /v1/memory_stores/{memory_store_id}/memories` and returns `Page<BetaManagedAgentsMemoryListItem>`, so each item in the page is a `BetaManagedAgentsMemoryListItem`.

`BetaManagedAgentsMemory` is what the `create`, `retrieve` and `update` methods on that same client return. A helper written for that type matches those three calls, and code that handles list results has to work with the list item type.